Objects that leave room for unlisted keys can't be described in a schema for Claude structured outputs. The schema below tries to permit extra string values and is rejected with a 400 error:

```json
{
  "type": "object",
  "properties": { "name": { "type": "string" } },
  "additionalProperties": { "type": "string" }
}
```

The keyword at fault is `additionalProperties`, which objects must set to `false`, in JSON outputs and strict tools alike. When the keys aren't known ahead of time, use an array whose items each hold a `key` and a `value`. Claude 5.5 and earlier models have some differing rules.